A lab's systems administrator listed `work` as an allowed folder for remote sessions on the compute server. After an update, graduate students can't use that folder at all.

Claude Desktop v3.6556.1 (2026-10-22) tightened how Code reads `allowedWorkspaceFolders`, the list of folders Claude may work in, on SSH hosts. An entry is left out, and allows nothing, unless it is a full path for that host and contains no `..`. The administrator needs `~/work` in place of `work`. On a Windows host the valid form is `C:\work`, and `\work` does not count.

Symbolic links have their own rule. A link that is listed inside another listed folder is left out too. If the lab lists `~/work` and also `~/work/datasets`, which is a link to shared storage, the administrator must list the folder the link points to.